Beatrice runs a dog grooming business and has already tested Claude on breed-specific coat care, a topic where she spots mistakes instantly. She noticed some things it did well and one spot where it slipped, and now she wonders whether that pattern belongs to this one assistant or shows up elsewhere too.

She can find out by running the same topic through a second AI tool, meaning a different model or platform. Beatrice keeps the subject the same, asks the second tool about it, and compares the results with her notes from Claude. The question to answer is whether the errors and strengths were the same. This comparison is an optional stretch step after the main testing, and it works because she picked a domain she can verify herself.